**Catching silently dropped stream fields in the Claude SDKs**

A field that a stream accumulator forgets to copy disappears without any notice, because the copying is hand-written. Anthropic's shared rules for the Claude SDKs guard against this with a tripwire test over the list of copied fields. The order of work for a newly generated field is to support it in both the stable and beta code first and to update the tripwire afterwards. The fields in question are those of `message_delta`.